**I'm new to Managed Agents in the Claude API. What actually is a "memory store", and how does my agent get at one?**

Think of it as a named container that holds an agent's memories. Each store belongs to a single workspace. In the beta Claude API, the object is a `BetaManagedAgentsMemoryStore`, and its `type` field reads `"memory_store"`.

An agent reaches a store once you attach it to a Managed Agents session by listing it in the session's `resources[]`. The store then gets mounted as a directory, and the agent can both read from it and write to it. You refer to the store by its `id`, which looks like `memstore_...`.